**Which C# SDK release supports API version 2026-10-21?**

A .NET project that needs Claude API version 2026-10-21 should look at the 13.x line of the Anthropic C# SDK. Support for that API version first shipped in 13.0.0, which came out on the same date as the API version's name, 2026-10-21. The change was marked as breaking, so a move from a 12.x release such as 12.60.0 to 13.0.0 crosses a breaking change.